**What does my event loop actually see when a streamed Claude request is refused and rerouted?**

*I'm writing a stream consumer and want to know which events to handle once the SDK's refusal fallback kicks in.*

You keep reading the same stream. The client-side fallback middleware (beta) in the Claude SDKs retries a request that ends with `stop_reason: "refusal"` on the models you list, and it adds the fallback model's events to the stream you already have open. Expect three things:

- A single `message_start` for the whole response, however many models were involved.
- A `fallback` block at each handover, meaning each point where the response moves to another model.
- `usage.iterations` in the final `message_delta`.

This applies to Create a Message calls made through the beta namespace. Other calls pass through the middleware untouched.